**Our vendor says its identity provider supports dynamic client registration. I assume I still have to create an OAuth app and give Claude Desktop a client ID?**

You don't. When the identity provider (the OAuth service the MCP server's vendor runs) supports dynamic client registration, there is nothing for you to register there. In the Enterprise Admin Console, set the managed MCP server's **OAuth** menu to **Auto-register (dynamic client registration)** and fill in no fields. Claude Desktop then registers itself as a client on each device, at the moment the user first signs in to that server. Creating an OAuth client by hand belongs to the other setting, **Bring your own client**, for providers that lack dynamic registration.